`scripts/test-cookbooks.sh` is the validation script for cookbooks in Anthropic's Claude for Legal repository. Contributors run it before pushing:

```
bash scripts/test-cookbooks.sh
```

The script does two things. It dry-runs every managed-agent cookbook, which are the `managed-agent-cookbooks/<name>/` directories used for headless deployment of agents, and it lints orchestrator tool scope.